**Browser use tool on Claude Opus 5.6**

The browser use tool is meant for tasks carried out inside webpages, and Claude Opus 5.6 supports it. For applications migrating from Claude Opus 4.7, 4.6, 4.5 or 4.1, this support is one of the changes that came with models released after those versions and that Claude Opus 5.6 includes.